**Our services are written in several languages, plus a few cURL scripts. What replaces each client when we leave Claude Models on Google Cloud (Anthropic managed) for the Google managed offering?**

Install the SDK package that provides the client for Claude Models on Google Cloud (Google managed), then swap `AnthropicGoogleCloud` for `AnthropicVertex`. These SDKs use their own names:

| SDK | Anthropic managed | Google managed |
| --- | --- | --- |
| C# | `AnthropicGoogleCloudClient` | `AnthropicVertexClient` |
| Go | `googlecloud.NewClient()` | `vertex.WithGoogleAuth()` |
| Java | `GoogleCloudBackend` | `VertexBackend` |
| PHP | `Anthropic\GoogleCloud\Client` | `Anthropic\Vertex\Client` |
| Ruby | `Anthropic::GoogleCloudClient` | `Anthropic::VertexClient` |
| Rust | `google_cloud::Client` | `vertex::Client` |

Both the import and the code that creates the client have to change. Your cURL scripts need more work, since each request takes a new URL, new headers, and a new body.